**Four document-review skills in the corporate-legal plugin, compared**

The corporate-legal plugin in Anthropic's claude-for-legal GitHub repository supports in-house corporate counsel. Its `tabular-review` skill, a set of instructions for Claude, explains how it differs from three neighboring skills.

| Skill | Job | What comes out |
|---|---|---|
| `tabular-review` | Extracts data points | A grid with one row per document and one column per data point |
| `diligence-issue-extraction` | Finds issues | Issues found in the documents |
| `material-contract-schedule` | Builds one specific table | The disclosure schedule |
| `ai-tool-handoff` | Passes bulk review to an outside platform | A handoff to Luminance or Kira |

The first two skills answer different questions. A lawyer who wants the effective date, counterparty and assignment terms pulled from every contract is asking for data points, which is the work of `tabular-review`. Spotting issues belongs to `diligence-issue-extraction`.

`tabular-review` and `material-contract-schedule` both produce tables, but they differ in scope. A tabular review takes whatever columns the user confirms, while `material-contract-schedule` exists to produce the disclosure schedule and nothing broader. Because that schedule is "a filtered, reformatted view of a tabular review," `material-contract-schedule` can take the output of `tabular-review` directly as its input.

`ai-tool-handoff` sends the bulk review elsewhere. Two conditions call for it: the corpus, meaning the full set of documents, is too large, or the team prefers a dedicated platform. In either case the review goes to Luminance or Kira.